**Q: If Canva's quota runs out halfway through a campaign, I figure Claude keeps retrying under social-content-engine until the calls go through. Is that what the skill says?**

No, the skill says to stop. If the Canva quota is hit even after budgeting, the social-content-engine skill in Anthropic's small-business plugin tells Claude to halt, surface the progress made so far, and ask the owner how to continue. It names three options: drop to single candidates (one design per calendar row), pause for an hour, or move on to captions with what is already done. Looping on retries appears in the skill's gotchas file only as part of the bad example, where it leaves the owner blocked.